**Q: Our parts catalog changes weekly, and technicians want to see where each answer came from. Is RAG the right technique for a Claude app like this, and will it just work?**

Your case matches what retrieval augmented generation (RAG) is particularly useful for. RAG fetches material from an external knowledge base and passes it to the model with the question, which suits tasks needing up-to-date information, domain-specific knowledge, or explicit citation of sources. A fast-changing, specialized catalog with traceable answers touches all three.

It isn't automatic, though. RAG's effectiveness depends on the quality and relevance of two things: the knowledge base itself, and whatever gets retrieved from it at runtime. A stale catalog weakens the answers, and so does a search that pulls the wrong part's page from a good catalog.